**Checking the SDK before joining or starting a Zoom meeting**

Meeting actions in a React Native app should not begin until the app has checked the initialization state of the Zoom Meeting SDK. In the lifecycle that the partner-built Zoom plugin for Claude recommends (the plugin lives in the anthropics/knowledge-work-plugins GitHub repository), this check sits between `initSDK` and the user's choice of `joinMeeting` or `startMeeting`. The app makes the check by calling `isInitialized()`.